Setting up async tools on the Claude Messages API, the feature for sending a slow tool's result later, involves one addition to the request: the wait tool has to be declared in `tools`, next to the application's custom tools.

```json
{ "type": "wait_20261101", "name": "wait" }
```

Claude calls this tool when it has nothing else to do or say until a result arrives. The feature comes with no beta header of its own, so none has to be added for it.